**Looking up one certificate from a ticket**

A support ticket lands on Marit's desk at a software company. It mentions a tunnel and one particular certificate by their identifiers, and she wants to pull up just that certificate rather than everything on the tunnel.

Anthropic's Tunnels API handles this with Get Tunnel Certificate, which retrieves a single tunnel certificate. The request is a `GET` whose path contains both identifiers: `{tunnel_id}` for the tunnel and `{certificate_id}` for the certificate.

```
GET /v1/tunnels/{tunnel_id}/certificates/{certificate_id}
anthropic-beta: mcp-tunnels-2026-06-22
```

The second line is required. The Tunnels API is in research preview, needs the `anthropic-beta: mcp-tunnels-2026-06-22` header, and may change without a deprecation period. Marit copies the two identifiers from the ticket into the path. Had she left off the certificate identifier, the shorter path `/v1/tunnels/{tunnel_id}/certificates` would have been the list operation instead.